**Where do my mid-chat instructions go when one Claude model in the route won't take system-role messages?**

Move them up a level for that model only. When your harness builds a Claude API request for a model that rejects mid-conversation `role: "system"` messages (Claude Sonnet 5, for example), omit those messages from that request and put whatever instructions and tools are still in force into its top-level `system` and `tools`. Treat this as a filter on the outgoing request, because the stored history must keep the messages. Once the route reaches a model that accepts them, send the full history again with the system messages in their original places. Apart from this one omission, every model gets the same `messages`, thinking blocks included.